**The advisor tool (beta) on the Claude API**

The advisor tool is a beta feature of the Claude API that pairs an executor model with a higher-intelligence advisor model. The executor runs the loop, and when it hits something that needs deeper reasoning it calls the advisor mid-generation, receives a plan or course correction, and continues. Anthropic's May 13, 2026 computer and browser use article notes that this happens server-side inside a single request, with no extra round trips on the developer's side.